Developers who reach Claude through Microsoft Foundry, Claude Platform on AWS, or the Claude API can set a fixed thinking budget on supported models. The same is true on Amazon Bedrock, including `bedrock-runtime`, and on Claude Models on Google Cloud, whether Anthropic managed or Google managed. Each of these platforms lists as stable the feature behind `budget_tokens`, which is extended thinking, a deprecated setting for earlier models.